"We buy through AWS, so cut the roadmap down to what Bedrock offers," a product manager tells the developer of a podcast-ad copywriting tool. The company actually uses Claude Platform on AWS, which Anthropic operates, while Amazon Bedrock is partner-operated and carries a feature subset.

Bedrock's feature-availability limits don't apply to Claude Platform on AWS. The developer treats it as first-party: the API surface matches with same-day parity, apart from per-feature exceptions worth checking. For Managed Agents there are three differences only. A session runs autonomously, without user events, for at most 6 hours before it needs reauthentication, and any user-role event continues it. Sessions on self-hosted environments can't attach memory stores, while cloud environments can. Self-hosted workers authenticate with IAM/SigV4 or an AWS-Console API key plus the `AnthropicSelfHostedEnvironmentAccess` managed policy, because Console-generated environment keys don't work against the AWS endpoint.